**Does the Claude API inject anything into my conversation when I use async tools, and do I need to handle it?**

It adds two kinds of text, and your application writes and parses neither.

The first is short text on running results (`tool_result` blocks with `status: "running"`) and on late results (further `tool_result` blocks sent for the same call). That text counts toward input tokens.

The second is a short paragraph that the API might add to the system prompt when the wait tool is in `tools`. It doesn't count toward input tokens, but it uses some of the context window. For planning, put the first kind in your input token estimates and the second in your context window budget.